`list`, `retrieve_metadata` and `delete` are the three remaining methods on `client.files()`, the Files API accessor in the Anthropic Rust SDK. They sit beside `upload`, which sends a file, and `download`, which fetches a file that Claude created. The three cover listing files, retrieving a file's metadata and deleting a file. Like the rest of the Files API in Rust, they need no beta header.